A developer's Claude Code request failed, and Beatriz, who operates the company's Claude apps gateway, is opening a ticket with the model provider. She wants an identifier that the provider's support team can use, and she isn't sure which provider handled the call.

The gateway's `inference` audit event, one of the single-line JSON records it writes to stderr, answers both questions. It records which upstream (the provider behind the gateway) served the request and the response status. It also records any `upstream_request_id` or `upstream_cloud_request_id`, which Beatriz can quote to the upstream's support.

Each field has a version requirement on the gateway server. The server needs Claude Code v2.1.295 or later for `upstream_request_id` and v2.1.311 or later for `upstream_cloud_request_id`. If a field is missing, she should check which version the gateway server runs.